Claude in Amazon Bedrock (`bedrock-mantle`) and Claude Managed Agents on Amazon Bedrock (beta) use different SDK clients. The client for `bedrock-mantle` is not the one through which the SDK calls Claude Managed Agents. The bearer tokens and model IDs used with `bedrock-mantle` also don't work with Claude Managed Agents.